**Our release freeze has to make skills on Claude Platform on AWS untouchable. Which denies give full coverage?**

Deny three IAM actions:

- `CreateSkill`, for `POST /v1/skills`
- `DeleteSkill`, for `DELETE /v1/skills/{id}`
- `UpdateSkill`, for `POST /v1/skills/{id}/versions` and `DELETE /v1/skills/{id}/versions/{version}`

`UpdateSkill` is the easy one to miss, because it governs both creating and deleting individual skill versions. A deny on `aws-external-anthropic:Create*` leaves version creation allowed, and a deny on `aws-external-anthropic:Delete*` leaves version deletion allowed, since neither wildcard matches an action whose name starts with `Update`. With all three actions denied, every write route under `/v1/skills` is blocked.